**My Safety Cases sync crashed mid-list. Can tomorrow's run resume from the saved page token?** *Other APIs I've used allow that.*

Don't resume that way. In Claude Platform's Safety Cases API (beta), a `next_page` value works only within one list result, so it shouldn't be kept between runs. The API also refuses it with a 400 error if the filters or the order differ, for example when the new run sends a different `updated_at[gte]`.

Start a fresh list request instead, with `updated_at[gte]` set to the largest `updated_at` you have read. Follow the new `next_page` values until one is `null`, and update your copies by `id`, since some Safety Cases can come back again.